A mod, which is a Claude Code plugin made of JavaScript or TypeScript event handlers, can add its own `/command`. The command runs the mod's function at once, and no Claude turn is involved. It works even while Claude is working, so the function doesn't have to wait for Claude to finish what it is doing.